At a logistics company, an agent that rewrites delivery routes starts making bad edits. The on-call engineer removes the application's Google Cloud access and assumes the work has halted, yet new edits keep appearing. The agent runs as a Claude Managed Agents (beta) session on Claude Models on Google Cloud (Anthropic managed).

This is expected behavior. Google Cloud IAM controls access on that platform, but revoking Google Cloud access does not stop a session that is already running.

The control that stops the work is the `user.interrupt` event, sent to the session by itself. It stops the model response immediately, though a running tool call can complete first. The session then goes `idle`, unless a workflow run keeps it `running`, because an interrupt ends no workflow run. Once it is `idle`, the engineer can archive it, which keeps the history and blocks new events. Edits already made are not undone.